A terminal may be able to draw kitty graphics protocol images with Unicode placeholders and still show dimmed `alt` text where a Claude Code mod's `Image` element should put a picture. In that situation the user can set `CLAUDE_CODE_FORCE_TERMINAL_IMAGES` to `1`. Four setups make this worse rather than better: GNU screen, tmux versions before 3.3, a tmux popup, and tmux with `allow-passthrough` off. There the picture still doesn't appear and a box takes the place of the `alt` text, so the variable should not be set.